**Pre-launch checklist for a Python service that federates from Kubernetes**

Use this list before a Python workload on a self-managed cluster (kubeadm, k3s, OpenShift or on-premise) goes live against the Claude API with Workload Identity Federation (WIF). WIF exchanges the pod's projected service account token for an Anthropic access token. A federation issuer registers the cluster that signs the token, and a federation rule states which tokens are accepted.

- [ ] **The issuer belongs to this cluster alone.** kubeadm clusters typically report `https://kubernetes.default.svc.cluster.local` as their issuer URL, so two clusters can share it. Where that happens with inline JWKS (signing keys pasted into the issuer), each cluster's keys are registered as a separate federation issuer, and the rule is bound to that issuer only.
- [ ] **The subject is pinned.** `subject_prefix` spells out the namespace and the service account name in full, for example `system:serviceaccount:inference:inference-worker`, and does not end in `*`.
- [ ] **The client takes no arguments.** The Anthropic Python SDK finds the federation settings in the pod's environment variables, so this smoke test is sufficient when run inside the pod:

```python
import anthropic

client = anthropic.Anthropic()

message = client.messages.create(
    model="claude-opus-5-6",
    max_tokens=1024,
    messages=[{"role": "user", "content": "Hello, Claude"}],
)
print(next(block.text for block in message.content if block.type == "text"))
```

It sends one message to `claude-opus-5-6` and prints the first block whose type is `text`.

- [ ] **The team knows what success looks like.** The result of a good exchange has two recognizable parts: an `access_token` with the prefix `sk-ant-oat01-`, and `expires_in`, a number of seconds.